**How is detekt configured in anthropic-sdk-java, and what happens with findings that were already in the code?**

The repository uses detekt for static analysis, and its configuration has two parts. One is an allowlist kept at `config/detekt/detekt.yml`. The other is a set of custom Java-interop rules that live in `anthropic-java-detekt-rules`. Findings that existed beforehand are baselined, and this is done per module, under `config/detekt/`. If you need to understand the static analysis setup of the Anthropic SDK for Java, look in `config/detekt/` for the allowlist and the baselines, and in `anthropic-java-detekt-rules` for the custom rules.